**Comparing the four metric groups in the Claude Code ROI Measurement Guide**

The Claude Code ROI Measurement Guide, found in the GitHub repository anthropics/claude-code-monitoring-guide, measures the return on investment (ROI) of using Claude Code. Its README sorts the key metrics that it tracks into four groups.

| Group | Metrics tracked |
|---|---|
| Cost Metrics | Total spend, cost per session, cost by model |
| Token Usage | Input/output tokens, cache efficiency |
| Productivity | PR count, commit frequency, session duration |
| Team Analytics | Usage by developer, adoption rates |

The first two groups describe what Claude Code usage consumes. Cost metrics give the spending as a total, then per session, then split by model. Token usage counts tokens, the units of text that a model reads as input and writes as output, and also follows cache efficiency.

The other two groups describe the work and the people doing it. Productivity covers the number of PRs (pull requests), how often commits are made and how long sessions last. Team analytics shows usage for each developer and the rates at which the tool is adopted.

Sessions appear on both sides of this comparison: cost per session is a cost metric, while session duration is listed under productivity.

The guide is written for individual developers as well as for managers of large engineering teams. Its goal for either reader is the same, which is to provide the tools and metrics for data-driven decisions about AI coding assistance.